The output of the tool result turn on the Claude API is text only when thinking is enabled and interleaved thinking is not. Once tool results have been passed back, Claude produces no additional thinking until the next `user` message. The exception, interleaved thinking, lets Claude think between tool calls. It is automatic for requests that use adaptive thinking, while support under manual extended thinking depends on the model.